A backend developer watches his AI coding model hit an error and retry edits on the same few lines. He wonders whether other teams have seen this and how much it limited them. Yoav Orlev, Head of Product at the vibe-coding platform Base44, described the pattern in Anthropic's July 15, 2026 customer story. He suggested that Claude models earlier than Claude Fable 5 couldn't be trusted with work on Base44's core platform. When stuck on an error, such a model would keep working the spot in front of it instead of recognizing that the fix probably already existed elsewhere in the code and searching for it. "The decision on what to do next is a crucial one and most of the time [earlier] models would take, I would say, a naive approach," Orlev said.